Suppose a Model Context Protocol (MCP) conformance test demands one behavior while the specification text describes another. The written specification wins, and the mismatch counts as a bug in the test, because tests are derived from that text and rank below it. This rule that specification text is authoritative comes from SEP-2484, the proposal on conformance test requirements created 2026-03-27.